`client.Files.Upload` in the Anthropic Go SDK is used in a short pattern: open the file, defer closing it, then pass it to the Claude Files API inside `anthropic.FileUploadParams`. The call returns the file's metadata and an error. This form works on SDK 1.65.0 or later and sends no beta header.

```go
f, _ := os.Open("./upload_me.txt")
defer f.Close()

meta, err := client.Files.Upload(ctx, anthropic.FileUploadParams{
    File: anthropic.File(f, "upload_me.txt", "text/plain"),
})
```